**Porting a shell script to Python. It streams `/v1/sessions/{session_id}/threads/{thread_id}/stream`, so I went looking for `threads.stream` in the SDK and found nothing. Where is it?**

It is nested under `events`. The Claude Managed Agents (beta) operation is StreamThreadEvents, which streams one thread (a subagent's events in a multiagent session) over server-sent events (SSE). Its URL and its SDK name don't line up:

- REST: `GET /v1/sessions/{session_id}/threads/{thread_id}/stream`, with no `events` segment
- Python and TypeScript: `client.beta.sessions.threads.events.stream`
- Go: `client.Beta.Sessions.Threads.Events.StreamEvents`

Your script's URL is correct as written and should not gain an `events` segment. In the Python port, the SDK also adds the `anthropic-beta: managed-agents-2026-04-01` header that the shell version has to send by hand.